**Q: Do I have to pick a category from a menu first when I give feedback on the TRES plugin?**

No, the order is the reverse. Step 2 (Understand the Feedback) of the `tres-request-skill-update` skill in the TRES Finance plugin for Claude Code tells Claude to let you describe the feedback in your own words first. Claude then classifies it based on what you said and checks the result with you: "It sounds like this is a {category} — is that right?" If the feedback concerns a specific skill or MCP tool, Claude is to identify which one. If it is general or about the plugin overall, Claude is to note that.